**"MAIN CLAIM: NOT PROVED" fallback in `/math-proof:siege`**

When the first finalize reply of the SHORT proof tail begins "MAIN CLAIM: NOT PROVED", the math-proof siege skill takes it to mean the certified chain did not survive the verify query. The session notes "tail: short, then full" in state.md and renames the verify files in the run directory: r3_verify.md to r3_verify.first.md and, where they exist, the answer and partial files to r3_verify.first.answer.md and r3_verify.first.partial.md. Select, commit wave and finalize then run once more as in the FULL tail. The fallback applies at most once, and the second pass carries finalize to the end whatever its reply's first line says.